**Q: I've been planning to pull users' Claude Desktop conversations and tool calls out of the Compliance API. Which event types do I query?**

None will give you that. On Claude for Government, the Compliance API runs server-side and records identity events and configuration events only. Tool calls and conversation content never appear in it. For session-level detail, look elsewhere: Chat and Cowork sessions keep a local audit log on the user's disk, which the app doesn't send off the device, and Claude Desktop's OpenTelemetry export can send tool-call metadata to your agency's own collector.